**Q: My Claude agent calls tools a lot. If my traces are formatted properly, how should one conversation look in the claude-api skill's full eval viewer?**

Open an example in the Transcripts tab of `report.html` and look for three kinds of elements. The system prompt appears as a collapsible card. User turns and assistant turns appear as distinct bubbles. Each tool call and each tool result gets a card of its own, separate from the text bubbles.

For a tool-heavy agent, the third point is the one to watch. A tool call that shows up as raw JSON inside a text bubble is a sign that the runner's trace writer is emitting the wrong format. Click into at least two examples to confirm the layout.